**Clearing your saved conversations in an Office app**

A person who wants to wipe their Claude for M365 conversation history in one Office app, such as Word, can do so without an administrator. All conversations saved for that user in that app are removed, and a fresh chat opens afterwards. When the app is Outlook, what Claude has learned about the user's writing is erased as well. The setting that does this is "Delete all", found in the add-in's settings under "Chat history".